Suppose an Owner leaves a Claude government organization and their account is deactivated in the organization admin portal. They can no longer sign in, yet a credential they could have seen may still be valid: an admin API key. Deactivation does not revoke these keys, and each one goes on working until an administrator revokes it. To close that remaining path, revoke every admin API key that the departed person could have seen, in addition to selecting **Deactivate** on their card on the **Users** page.